Hiroshi's automation for creating groups in Claude Enterprise stops with an HTTP 403, and his log prints only the status number. He wants the log to show the specific reason that the API gave.

His code calls Create RBAC Group in the Claude API, `POST /v1/organizations/rbac_groups`, which is in beta and limited to Claude Enterprise organizations (RBAC means role-based access control). This endpoint has one error code of its own, `sandbox_egress_restricted`, returned with HTTP status 403. The code is the value of `error.details.error_code` in the response body, so Hiroshi should parse the body and log that field next to the status.

His handler also needs a fallback branch. Like any method of the Claude API, Create RBAC Group can return the general HTTP errors as well, so a failed request won't always carry `sandbox_egress_restricted`.